**We're migrating to new egress IPs. I added the range, called the allowlist endpoint from the new network, and it worked. Safe to drop the old range?**

Not on that evidence. The Claude Admin API's IP allowlist endpoints (beta, header `admin-ip-allowlist-2026-10-22`) pick up a change within seconds, so a successful call to them doesn't prove the change has reached your other traffic. Leave both ranges listed until the move is finished:

1. Add the new range and keep the old one.
2. Wait about 15 minutes, then confirm that the apps and traffic you're moving work from the new range.
3. Move the traffic.
4. Remove the old range, sending that request from an address that remains on the list.